# How to prepare and test an MCP elicitation form for Claude

Elicitation lets a remote Model Context Protocol (MCP) server ask the person using Claude for input during a tool call. These steps take a form request from draft to a live test on specification version 2026-07-28.

1. **Write a short `message`.** A Claude chat conversation displays it as a single paragraph of plain text, so skip formatting. Stay within 4,000 characters and put the essential instruction first, because Claude can cut anything beyond that length.

2. **Check the schema against the specification.** Claude Code on the web (claude.ai/code) can refuse a form that uses a field type, string format or schema keyword outside what the specification allows. It can also refuse one with more than 64 fields or a choice with more than 256 options.

3. **Read the capability on every call.** Look at `params._meta["io.modelcontextprotocol/clientCapabilities"]` on each `tools/call`. When it declares no `elicitation`, return an ordinary result that says what's missing instead of asking.

4. **Ask near the start of the call.** Chat conversations differ in how they time an answer, and the server can't detect which limit is active. Sending the request early gives the person the most time where the limit covers the whole call.

5. **Keep state alive for four minutes or more.** An answer and its `requestState` should remain acceptable for at least four minutes after the request is sent.

6. **Test with a real call.** Add the server to Claude as a custom connector and watch a real call. See how the `message` reads, submit the form, and confirm that the server validates every answer. For cloud sessions, test at claude.ai/code, because a cloud session in the Android app doesn't always show a form or link.